# Tracing an escalation ladder, rung by rung

A coding assistant starts each task on Claude Sonnet 5 and escalates when the work gets harder, replaying every `thinking` block. On each request the Claude API runs a model check: does the current model read blocks from the model that wrote them? Unreadable blocks are dropped as `model_binding_mismatch` and the response stays a 200.

**Rung 1, Claude Sonnet 5 to Claude Sonnet 5.5.** The reasoning is kept. Claude Sonnet 5.5 also reads Claude Opus 4.8, Claude Haiku 4.5, earlier models and Claude Haiku 5.5.

**Rung 2, up to Claude Opus 5.5.** The reasoning is kept again. This move returned `input_transformations` of `[]` when observed on the Claude API on 2026-10-14. Claude Opus 5.5 also reads Claude Opus 5, earlier Opus, Sonnet and Haiku models, and Claude Haiku 5.5.

**Rung 3, up to Claude Fable 5.1.** The history now mixes authors. Claude Fable 5.1, like Claude Mythos 5.1, reads the Claude Opus 5.5 blocks but not the Claude Sonnet 5.5 ones, which are dropped. Claude Fable 5.2 or Claude Mythos 5.2 at the top would read both sets, as would Claude Opus 5.6 and Claude Sonnet 5.6. Claude Opus 5.5 to Claude Fable 5.2 returned `[]` on the Claude API on 2026-11-25.

**Descending.** Both upper steps work in one direction only. Claude Opus 5.5 reads nothing from Claude Fable or Claude Mythos models. Claude Sonnet 5.5 reads nothing from those families, from Claude Opus 5.5 or from Claude Opus 5.

The ladder behaves this way on any platform offering both models of a step, Amazon Bedrock and Microsoft Foundry included.